**Custom roles and connectors on Claude Enterprise**

Custom roles on Claude Enterprise plans cover connectors. An admin configuring a custom role makes two kinds of choice: which connectors are available to that role, and which individual tools on those connectors the role's members can use. The permission works at the level of the single tool as well as the whole connector, so making a connector available to a role does not have to mean opening all of its tools. These decisions are made separately for each custom role.